A cleanup script that resets organization-owned plugins to their marketplace defaults can receive `404` for a plugin that exists. One cause is that there was nothing to remove: the plugin was already inheriting the default, so the `organization` target held no setting. A group that has no setting of its own on the plugin produces the same status. This is how the Claude Enterprise Plugins API answers `DELETE /v1/organizations/plugins/{plugin_id}/installation_settings/{target}` for a target without its own installation setting.